Each night, Lena's script pages through all the customers of her security-tooling company and flags anyone whose special access looks empty. One approved penetration tester gets flagged every time.

The script reads `programs.cyber` on the Claude API's beta `BetaUserProfile`, which is the profile's standing in Anthropic's Cyber Verification Program. The value is `null` when the profile has no status in the program, but only retrieving the individual profile gives the full answer. A list response or an update response can show `null`, or a status other than `active`, for a profile that reads `active` when retrieved.

Lena can keep using the list to collect `uprof_` IDs, then retrieve each profile before flagging it. The `programs` field is present when the request sends no user-profiles beta header and is absent under `user-profiles-2026-09-04` and earlier headers.